**Q: `auto_raise.expires_at` on one of our spend limits is already in the past but the higher amount is still there. Bug in the provider?**

It is expected behavior. On the Anthropic Terraform resource `anthropic_beta_spend_limit`, `auto_raise` describes an automatic raise on a Claude Enterprise member's per-user limit, and its `expires_at` field is an RFC 3339 datetime marking when the raise expires, which is the start of the limit's next period. The revert does not happen at exactly that instant. The limit keeps the raised amount until Anthropic reverts it some time later, so you can see an `expires_at` value that has already passed while the raised amount still applies.